**Older wording of the marketplace source-mismatch error**

Adding a plugin marketplace from a source that disagrees with its `extraKnownMarketplaces` declaration fails in Claude Code, and the text of the refusal depends on the version. The current form is `Cannot add marketplace "<name>": its source doesn't match its extraKnownMarketplaces entry in user or managed settings`. Before v2.1.287, the same failure read `Cannot add marketplace "<name>": its network source differs from the one declared for it in settings (kind, target, or a fetch-shaping field such as headers / ref / path / sparsePaths)`.